**Cowork cloud sessions that send no telemetry**

A Cowork cloud session that never receives a message exports no OpenTelemetry data for its organization as of Claude Code 2.1.326. The export is held back until the session's first turn, so a session with no turn sends nothing at all. Organizations that follow their session numbers may see a lower figure for `claude_code.session.count`.